**Q: Agent on the Claude API. What's the leanest way to get its final answer out?**

Give the agent a tool whose job is to submit the final answer, and make that tool's schema the output format itself. The model finishes the task by calling the tool with the fields you defined. For an agent, this is the tightest output shape available. Tightness matters for latency because the model writes tokens one at a time, so anything it leaves unwritten shortens the time to finish. Since a narrow schema can leave no room for content the task requires, run your eval with the submit tool in place and confirm quality holds before you ship it.